**System security: monitoring, anti-malware and network segmentation**

System security is one of the two categories of measures that Anthropic uses to protect the data of consumer Claude users, meaning people on plans such as Claude Free, Pro and Max, including when they use Claude Code from those accounts. Among the measures in this category are regular security monitoring and vulnerability checks, anti-malware protection that is kept up to date, and network segmentation. These are part of a longer, non-exhaustive list.